Converting a photo into the Claude API's image format is not the app's job when it uses Claude for Foundation Models (beta Swift package; iOS 27, macOS 27, visionOS 27 and watchOS 27 betas). The app passes image content the standard way through Apple's session API, and the package translates it. This applies to models whose capabilities include image input, which are the ones that declare the Foundation Models framework's vision capability.